**I'm new to this. Instructions is blank for my folder in the Claude Desktop Code tab and I have no idea what to put there. Is there a starting point?**

Yes. In a local session, **Instructions** on the **Environment** card (one of the session details cards beside the chat) is where you view and edit the folder's `CLAUDE.md`. When it's empty, click **Draft for me**, and Claude proposes instructions based on the files in that folder, so you don't start from a blank page. Keep in mind that viewing and editing **Instructions** this way needs a Pro, Max, Ultra, Team, or Enterprise plan and Claude Desktop v18.19841.0 or later.